**Members dialog controls and queued-message actions in Code**

The members dialog for shared projects gained two owner controls in the Code part of Claude Desktop v1.22209.0, released on 2026-07-16. Project owners could remove members from a shared project and copy an invite link there. Queued messages, the ones waiting to be sent, received per-row actions in the same release: Edit in composer, Send now, and Remove. Those actions came with right-click support.